**Our customer hit the spend cap they set for our app halfway through the month. Are they locked out until their billing cycle rolls over? They're in a different time zone, if that matters.**

Their local time doesn't set the reset. With Linked billing (in beta on the Claude API), the spend cap is the monthly US dollar limit on what your app can bill a customer's Claude organization. Refusals caused by it last until 00:00 UTC on the first day of the next month.

The customer doesn't have to wait, though. Refusals also end when they raise or remove the cap, which a member with the Admin or Billing role does on the Linked platforms page in their Claude Console. A change takes about a minute to apply, so a retry right after saving may still be refused.